Two people editing the same Claude Managed Agents agent can avoid overwriting each other by sending the version they believe is current; if it does not match, the API answers 409. Without that optional `version` field, the last write wins. With `BASE` as the API base URL and `H` as the header array, a guarded request looks like this:

```bash
curl -sS --fail-with-body "$BASE/agents/$AGENT_ID" "${H[@]}" \
  -d '{"version": '$AGENT_VERSION', "system": "...new instructions..."}'
```

This is an agent update, also available as `ant beta:agents update`. It yields a new version, preserves omitted fields, and treats arrays as full replacements.